# How to rank workspaces by requests and read every page

This procedure uses `GET /v1/organizations/analytics/usage`, the Claude API's beta endpoint for token usage broken out by dimension. It requires an API key with the `read:analytics` scope or an Admin API key. Organizations with HIPAA readiness enabled cannot use it and receive a 400 error.

**1. Choose what each row represents.** Add `group_by[]=workspace_id` for one row per workspace. To restrict the report to known workspaces, pass their tagged IDs (`wrkspc_...`) in `workspace_ids[]`. Other entities work the same way, each filter taking up to 100 items:

- `session_ids[]` with `session_id` covers Claude Managed Agents sessions (`sesn_...`).
- `user_profile_ids[]` with `user_profile_id` covers user profiles (`uprof_...`).
- `slack_channel_ids[]` with `slack_channel_id` covers usage that originated in particular Slack channels.

**2. Pick the ranking.** Rows are ranked by `total_tokens` unless `order_by` says otherwise. The other values are `output_tokens`, `requests`, `uncached_input_tokens` and `time`, which needs `time_bucket_width` to take effect. Direction comes from `order`, either `asc` or `desc`, with `desc` as the default.

**3. Set the page size.** `limit` takes 1 to 1000 rows and falls back to 20. The `cost_type` and `token_type` fan-out rows that can push `data` past the limit exist only on the cost endpoint.

```
GET /v1/organizations/analytics/usage?starting_at=2026-03-01T00:00:00Z&ending_at=2026-03-15T00:00:00Z&group_by[]=workspace_id&order_by=requests&limit=100
```

**4. Fetch the rest.** Take the `next_page` value from the response and send it as the `page` query parameter. The value is an opaque cursor, so pass it back unchanged rather than building or parsing it.

```
GET /v1/organizations/analytics/usage?starting_at=2026-03-01T00:00:00Z&ending_at=2026-03-15T00:00:00Z&group_by[]=workspace_id&order_by=requests&limit=100&page=<next_page value>
```